Helen is the Primary Owner of her company's Claude Enterprise organization. She learns that a few employees link their work services to personal Claude accounts instead of the company one, and her reminder emails asking them to switch haven't changed much.

Claude has a control for this on Enterprise plans. Connectors are the links that let Claude access a service, retrieve data and act in it. Owners and Primary Owners of an Enterprise organization can restrict verified-domain connectors to their enterprise, which prevents services on the organization's verified domains from being connected to Claude accounts outside the organization. The restriction covers services on domains that the organization has verified. As Primary Owner, Helen has the role needed to apply it.